`headers_wo`, the map of request headers on the Anthropic Terraform provider's `anthropic_beta_telemetry_destination` resource, rejects reserved header names. Examples include `host`, `cookie` and `user-agent`, along with names that start with `content-`, `proxy-`, `x-forwarded-` or `anthropic-`. For this check, `_` in a name counts as `-`, so `user_agent` is treated the same way as `user-agent`.